**Procedure: checking where a federation rule is really enabled**

A clean `terraform plan` from the Anthropic Terraform provider doesn't prove that an `anthropic_federation_rule` is enabled only where the configuration says. Follow this order.

**Read `applies_to_all_workspaces` first.** When it is `true`, the answer is every workspace. The `workspace_ids` list limits nothing then, and adding or removing an `anthropic_federation_rule_workspace`, or enabling the rule somewhere outside Terraform, only edits the list.

**Write down what you declared.** Count one workspace for the rule's own `workspace_id` and one for each `anthropic_federation_rule_workspace`.

**Refresh before you apply.**

```bash
terraform plan -refresh-only
```

If someone enabled the rule in another workspace outside Terraform, a plain plan reports no changes and Terraform leaves the rule enabled there. The refresh-only plan shows the extra workspace in `workspace_ids`. Timing matters: the next `terraform apply` saves the new list in state, and no later plan shows the addition. The Compliance API still records the change and who made it.

**Narrow the rule if needed.** In a single apply, set `applies_to_all_workspaces` to `false` and set the rule's `workspace_id`. From then on, the rule is enabled only in the workspaces on `workspace_ids`. That list may include more than the workspace you set, so compare it with what you declared.

**If the plan itself fails.** For an object deleted or archived outside Terraform, a plan normally warns that it is gone and proposes to create it again. Federation resources, service accounts, and workspace service accounts are the exception when the credential is a federation profile or login without `org:admin`: that credential gets an error.